How much say you have over a failed tool call in Claude's beta tool runner (the SDK helper that executes tools for you) varies by language. In C#, results can't be inspected on their way to Claude, but you can choose the error content: throw `BetaToolError` inside the tool, and it becomes a `tool_result` marked `is_error: true`. Checking results first, to halt a run or apply your own handling, is possible in Python through `runner.generate_tool_call_response()` and in TypeScript through `runner.generateToolResponse()`.